Exact-byte prefix matching is the single rule from which the rest of Claude API prompt caching follows. Each `cache_control` breakpoint has a cache key derived from the bytes of the rendered prompt up to that point. If one byte differs at position N, every breakpoint at position N or later is invalidated, even when all the text after N is unchanged. Prompt-building code should be designed around this constraint.